An independent adviser to a fast-growing dental supplies company keeps hearing that "private equity would love this", and he wants to separate the funds by what they would actually do with the business.

The buyer-list skill in the Investment Banking plugin of Anthropic's anthropics/financial-services repository divides private-equity and financial buyers, also called sponsors, into three types. Platform investors are sponsors looking for a new platform in the sector, and the criteria for them are fund size, sector focus and deal size range. Add-on buyers are sponsors with existing portfolio companies that could acquire the target as a bolt-on; for these, the skill calls for identifying the specific portfolio company and the synergy rationale. Growth equity applies to earlier-stage or high-growth targets, and the skill notes whether the preference is for a minority or a majority stake.